**`first-mod.test.ts`: a basic Claude Code mod test**

`first-mod/tests/first-mod.test.ts` tests a mod whose `/tally` command reports how many tool calls it has counted. It registers a stub (a hook answering in Claude Code's place), fires two tool calls, and checks the command's reply.

```typescript
import { expect, test } from 'claude-code/testing'

test('/tally reports the tool calls the mod has seen', async ($, on) => {
  on('tool.call', () => ({ result: 'ok' }))

  await $.tool.call({ tool: 'Bash', command: 'ls' })
  await $.tool.call({ tool: 'Read', file_path: 'README.md' })

  const answer = await $.command.run({ command: 'tally', args: '' })
  expect(answer.text).toBe('Claude has made 2 tool calls since this mod loaded')
})
```

Both calls pass through the mod's `tool.call` hook to the stub, so `ls` never runs and `README.md` is never read. `answer` is what the `command.run` hook returned.